**How to wire a control bar in a Zoom Video SDK for Web app**

These steps follow the video-sdk/web skill of the Zoom plugin in Anthropic's knowledge-work-plugins repository. They assume that `client.join()` has completed and that `stream` holds the media stream from `client.getMediaStream()`, which returns `undefined` before the join.

1. Connect the camera button. One call turns video on and another turns it off.

```javascript
await stream.startVideo();
await stream.stopVideo();
```

2. Connect the audio buttons. Audio has four calls, covering start, mute, unmute and stop.

```javascript
await stream.startAudio();
await stream.muteAudio();
await stream.unmuteAudio();
await stream.stopAudio();
```

3. Fill the device menus. The stream has a separate list method for cameras, microphones and speakers, and a matching switch method that takes the ID of the chosen device.

```javascript
const cameras = stream.getCameraList();
const mics = stream.getMicList();
const speakers = stream.getSpeakerList();

await stream.switchCamera(cameraId);
await stream.switchMicrophone(micId);
await stream.switchSpeaker(speakerId);
```

4. Add the exit buttons. These belong to the client rather than the stream, and the argument decides the effect. With no argument, the user leaves and the other participants stay in the session. With `true`, the session ends for all participants, and only the host can do that.

```javascript
await client.leave();      // leave, others stay
await client.leave(true);  // end for all, host only
```

A finished bar therefore calls the stream for camera, audio and device controls, and the client for leaving or ending the session.